A default that counts as "industry standard" may not match how a particular organization works, so it should not be assumed when a plugin is being tailored to that organization. When neither the user's earlier free-form input nor a search of the company's knowledge MCPs (chat, documents, email) has produced a specific answer, Claude is instructed to put the question to the user with AskUserQuestion. A clear answer from either place, by contrast, goes in without a confirmation step. This is the Phase 3 rule of Anthropic's cowork-plugin-customizer skill, published in the knowledge-work-plugins repository.